If a federation rule that was archived is missing from a Claude API listing, that is the default behavior: `GET /v1/organizations/federation_rules` (List Federation Rules) excludes archived rules unless asked for them. To get archived rules in the response as well, set the boolean query parameter `include_archived` to `true`. Omitting it has the same effect as false. The request needs an OAuth access token with the `org:admin` scope rather than an Admin API key.